# Pull request: add Claude smoke tests to the Go and Java services

## Summary

Both services will call Claude Opus 5.6 through Anthropic's client SDKs. I chose the SDKs because streaming, retries and error handling ship with them. Should other teams follow, SDKs also cover Python, TypeScript, C#, PHP, Ruby and, in beta, Rust.

## Go

The dependency was added with `go get github.com/anthropics/anthropic-sdk-go/v2`.

```go
package main

import (
	"context"
	"fmt"
	"log"

	"github.com/anthropics/anthropic-sdk-go/v2"
)

func main() {
	client := anthropic.NewClient()
	hello := anthropic.NewTextBlock("Hello, Claude")
	params := anthropic.MessageNewParams{
		Model:     anthropic.ModelClaudeOpus5_6,
		MaxTokens: 1024,
		Messages:  []anthropic.MessageParam{anthropic.NewUserMessage(hello)},
	}
	message, err := client.Messages.New(context.TODO(), params)
	if err != nil {
		log.Fatal(err)
	}
	fmt.Println(message.Content)
}
```

## Java

The Maven Central artifact is declared as `implementation("com.anthropic:anthropic-java:3.27.0")`.

```java
import com.anthropic.client.okhttp.AnthropicOkHttpClient;
import com.anthropic.models.messages.MessageCreateParams;
import com.anthropic.models.messages.Model;

static void main() {
    var client = AnthropicOkHttpClient.fromEnv();
    var message = client.messages().create(MessageCreateParams.builder()
        .model(Model.CLAUDE_OPUS_5_6)
        .maxTokens(1024)
        .addUserMessage("Hello, Claude")
        .build());
    IO.println(message.content());
}
```

## Please look closely at

- The `/v2` suffix. It is part of the Go module path, so it appears in the `go get` command and again in the import.
- The two layers around the Go prompt. The text becomes a block through `NewTextBlock`, and the block becomes a user message through `NewUserMessage`. Java's builder takes the string in one step with `addUserMessage`.
- The Go error check. `client.Messages.New` takes a context first and returns an `err`, which is tested before `message.Content` is touched.
- The Java chain. It closes with `.build()`, and `messages()` and `content()` are method calls with parentheses.